When the agent in a florist's ordering app asks how many peonies are in the cooler, the app looks it up and sends the answer back. The developer wrote a helper that waits for any sent event to go from "no timestamp" to "timestamp" before it logs delivery. For stock answers the helper never sees the first state.

In Claude Managed Agents, that answer is a `user.custom_tool_result` event, the result of a custom tool call. It is one of three sent types processed as soon as the session receives them. The others are `user.tool_result` and `user.define_outcome`, which starts a rubric-graded iterate loop. All three are echoed back with `processed_at` already populated.

The helper should accept a filled `processed_at` on first sight. The `null` value belongs to other sent events, such as a `user.message`, while they are queued behind earlier ones.